A customer success manager, Tomás, has a regular monthly call with a medium-sized client and a fifteen-minute catch-up with a three-person agency. Neither has a deal open or a contract ending soon, and he doesn't want to read a long dossier before either one.

For meetings like these, the weekly-prep-brief skill in the partner-built Common Room plugin (in Anthropic's knowledge-work-plugins repository) sets lighter research. Its briefing guide tells Claude to match depth to account type. A routine call with a mid-market customer gets Standard depth, which means abbreviated account research plus the key attendee. A quick check-in with a small account gets Minimal depth, which means 3-4 bullets and a single attendee. Tomás's monthly call would come with a shortened account summary and notes on the main contact, while the agency catch-up would be reduced to a few bullets about one person.